**Q: Our shared HTTP client adds `computer-use-2025-11-24` to all desktop automation calls to Claude. Which calls really need it?**

Only the calls that declare the earlier `computer_20251124` tool. That tool is tied to the beta `computer-use-2025-11-24`. The current form of computer use, the computer toolset declared as `{"type": "computer_toolset_20260801"}`, is generally available and needs no beta header.

The two forms can't share a request, so every call falls on one side:

- `computer_toolset_20260801`: no beta header is needed.
- `computer_20251124`: send the beta `computer-use-2025-11-24`, on the models and platforms that still offer this tool.

Let the tool type in the request decide whether your client adds the header.